https://platform.claude.com/docs/en/about-claude/model-deprecations is the address of Anthropic's Model deprecations list. It covers all API deprecations and gives recommended replacements alongside them. The list exists because Anthropic regularly retires older Claude models as safer and more capable ones launch. Someone maintaining an integration with the Claude API, including one reached through Claude Models on Google Cloud (Anthropic managed), can use it to check the models that their code calls.